In hint mode, a chemistry tutoring app should nudge a student toward the method without running its equation-balancing tool. The developer has been adding "please don't use tools now" to the prompt and wants a real switch instead of a polite request.

The Claude API offers one in the `tool_choice` parameter, which controls when Claude uses tools:

```json
"tool_choice": {"type": "none"}
```

With `none`, Claude cannot use tools in that request. Hint-mode requests carry this value, and solve-mode requests go back to `{"type": "auto"}`, the default that lets Claude decide.

The app runs on Claude Sonnet 5.6, one of the models that return a 400 for the forcing values `any` and `tool`. That restriction leaves `none` and `auto` untouched, on Claude Sonnet 5.6 and equally on Claude Sonnet 5.5, Claude Opus 5.5 and 5.6, Claude Fable 5.1 and 5.2, and Claude Mythos 5.1 and 5.2.